**Runtime drift and post-admission change (MCP Security IG)**

The Model Context Protocol (MCP) Security Interest Group covers runtime drift and post-admission change. The term refers to changes in an MCP server's tools, schemas or behavior that happen after the server has been approved. The group looks at how those changes should be treated and whether they amount to versioning, re-approval or security events.